Without usage history, or with surfaces that are new to its members, a Claude Enterprise organization has little basis for sizing a group's spend cap. It can begin with a tight limit and learn from each increase request that members send. After the first month backs up a new figure, the group cap is re-based to observed usage, which replaces a string of small approvals. The approach is summed up as "tight, raised on evidence."